# Questions a finance team asks about the Claude Team plan

**Can we pay by bank transfer?**
No. ACH bank transfers and other non-card forms of payment aren't accepted at this time. The Team plan is paid with a credit, debit, or prepaid card.

**When is the card charged, and for what?**
The charge lands at the start of each billing cycle, on the payment method on file. It is calculated from the number of seats that the plan holds when the cycle begins. Members added or seats upgraded later in the cycle are charged at once, at a prorated amount.

**Will API usage from the monthly API credits appear on the plan's bill?**
It won't, because that usage is never charged to the Claude plan. To see the credits, open the Claude Console and go to Settings > Billing in the linked Console organization, which lists the amount and expiry date of all credits.

**Do we have to ask for invoices?**
No request is needed. Anthropic emails all Team plan invoices automatically to the organization's billing email address or addresses. Searching a recipient's inbox for "Your receipt from Anthropic", the subject line on these messages, turns up previous ones.

**Our Team plan access is no longer active. How do we get it back?**
An organization owner goes to Organization settings > Billing and resubscribes there.